**`PreToolUse` hook (Claude Agent SDK)**

`PreToolUse` is a hook event in the Claude Agent SDK, available in both Python and TypeScript. A hook is a callback that fires at a specific point in the agent loop, and this one fires before a tool executes. Its common uses are validating the inputs of a tool call and blocking dangerous commands. If the callback rejects the call, the tool does not run, and Claude gets the rejection message in place of a tool result.